Conversation content is one of the two kinds of data that the Claude Compliance API makes available programmatically, the other being activity events. According to Anthropic, this content comes from Claude Enterprise and is made up of chats, uploaded files and projects. Claude Enterprise is the only origin that Anthropic names for conversation content, whereas it describes activity events as covering the Claude Platform as well.